**Q: I've added my mixed-auth MCP server to Claude as a custom connector. What should I actually see in a chat if I built it properly?**

Try both paths in one conversation. Mixed auth, or lazy authentication, means sign-in is requested only when Claude calls a protected tool. First make a public request, such as asking Claude to list products. No sign-in prompt should appear. Then make a protected request, such as asking for your orders. An inline **Connect** card should appear, and after you authenticate the same call completes. One exception applies: if your organization has Enterprise Managed Auth configured for the connector, a silent token exchange replaces the card. Seeing "please sign in" text in the chat instead of **Connect** means the server isn't returning a transport-level `401`.